**Reading the message history of a specific chat**

When the goal is to read the messages in one particular chat, along with its file metadata, Anthropic's Compliance API provides a `GET` request built from the chat's identifier followed by `/messages`. The identifier goes in the `claude_chat_id` slot of the path. This endpoint is named Get chat messages:

```
GET /v1/compliance/apps/chats/{claude_chat_id}/messages
```